Surveyors at a property firm complain that the newest release of an in-house Claude Enterprise extension formats their reports badly. The developer who maintains it wants a one-step script that downloads the files for comparison and switches everyone to the earlier release.

The Plugins API covers this, using two scopes on an Enterprise Admin API key. `read:plugins` reads plugins and their settings and downloads plugin files. `write:plugins` chooses which version members are served, and it also uploads plugins and versions, changes installation settings, and deletes plugins.

The delete permission extends to members' personal plugins, so a key with `write:plugins` can remove more than the firm's shared ones. The script needs both scopes, because `write:plugins` does not cover the read endpoints used for the download.